Grant writers at a small nonprofit use a Rust tool that drafts proposals with Claude. They have two complaints: the screen stays empty until a draft is done, and the longest drafts fail with an error before any text shows up.

Both symptoms point to the method being called. The tool uses `client.messages().create(params)` from the Anthropic Rust SDK, which is in beta, and `create()` hands back only the finished message. Its sibling `create_stream()` returns events as they arrive, so text can be shown while the draft is still being written:

```rust
let mut stream = client.messages().create_stream(params).accumulate().await?;
while let Some(event) = stream.try_next().await? {
    if let Some(text) = event.text_delta() {
        print!("{text}");
    }
}
```

Switching also removes the error. Replies with a large `max_tokens` value have to be streamed, because the SDK returns an error when they aren't.